Accepting terms is not enough to unlock this beta feature on Claude Platform on AWS. Anthropic must also hold a record stating that your organization does not process protected health information (PHI), and with it in place the organization gives up HIPAA readiness. The record comes either from PHI prompts in the Verification Portal or, when none appear, from a request to your Anthropic account team. Only with both the terms and the record does the organization get Enterprise Frontier Safeguards.